Nadia builds tools for a theater company and wants to ask Claude which scenes of a script need the full cast. She has the script file ready as base64 text but cannot decide whether the file and the question travel separately or together. They travel together. The Claude Cookbook PDF notebook sends the Claude API a single message with `"role": "user"`, and its `content` is a list of two blocks. The PDF document block, which carries the file, comes first, and a text block with the question follows. In Python:

```python
prompt = "Which scenes need the full cast?"
messages = [
    {
        "role": "user",
        "content": [
            {"type": "document", "source": {"type": "base64", "media_type": "application/pdf", "data": base64_string}},
            {"type": "text", "text": prompt}
        ]
    }
]
```

Nadia then hands this `messages` list to `client.messages.create` in the Anthropic Python SDK.